`{{CCY}}` is the currency placeholder in the business-pulse output template of Anthropic's Small Business plugin. It stands for the business's ISO currency code, such as `AUD`, `GBP` or `USD`, taken from the `## Business context` block. The template tells Claude to put that code before the figure and never to emit a bare symbol such as `$`. Thousands take the form `AUD 43k`, millions take the form `GBP 1.2m`, and unnecessary decimals are left out.